**`CronCreate` output in the Claude Agent SDK for TypeScript**

`CronCreate` returns details of the scheduled job it created, typed in the TypeScript Agent SDK as `CronCreateOutput`. Three fields are always there: the job's `id`, a human-readable schedule in `humanSchedule`, and the boolean `recurring`. The optional `durable` boolean tells where the job lives. It is true when the job is persisted to `.claude/scheduled_tasks.json` and false when the job is session-only.

```typescript
// Core fields of the output
type CronCreateOutput = {
  id: string;
  humanSchedule: string;
  recurring: boolean;
  durable?: boolean;
};
```